The message attached to `tool_use_limit_reached_error` tells you which problem ended a turn in self-hosted Claude Managed Agents. Text that starts with `This turn stopped because 5 model responses` means that replies ran out of room during a tool call. That's a separate cause from the fixed limit of 500 tool-calling replies in a row on the primary thread with no worker or client answer between them. When you see this text, ask the agent for the work in smaller pieces.